An online language tutor saves lesson conversations as arrays and rebuilds message objects from them when a student returns. Its PHP code also builds new turns by creating an empty message and adding the text afterwards. Both paths now stop with "Call to undefined method".

With the Claude API PHP SDK for API version `2026-10-21`, `MessageParam::fromArray()` and `(new MessageParam())->withContent()` throw exactly that error. These methods belong on the class for a role: `UserMessageParam`, `AssistantMessageParam` or `SystemMessageParam`, all in `Anthropic\Messages`. Each of these classes sets `role` itself.

The developer picks the class by who spoke. A stored student turn goes to `UserMessageParam::fromArray()`, a stored reply to `AssistantMessageParam::fromArray()`, and a fresh student turn is built this way:

```php
(new UserMessageParam())->withContent('Hello, Claude');
```